# Forum Thread: "Which file does my service token go in?"

**Question.** I'm putting our Claude Managed Agents setup in git and syncing it with `ant apply` from Anthropic's `ant` CLI (version 2.18.0 or later, as required). I have `vaults/team.yaml`. Do I add the token there? And what do the other non-agent files hold?

**Accepted answer.** Leave the token out. A vault file describes the container and nothing inside it: `display_name`, plus metadata if you want it. A credential never goes in that file.

```yaml
# vaults/team.yaml
display_name: Team
```

Vaults are one of six resource kinds that `ant apply` is recommended for. The other five are agents, environments, skills, memory stores and deployments. Each resource is a single file, apart from a skill, which is a directory. The usual homes are `agents/`, `environments/`, `skills/`, `memory_stores/`, `vaults/` and `deployments/`.

For the rest of your question:

*Environment.* The YAML is the environment create body.

```yaml
# environments/cloud.yaml
name: summarizer-env
config: {type: cloud, networking: {type: limited, allow_package_managers: true}}
```

*Skill.* `skills/pr-summary/` qualifies because `SKILL.md` sits at the root of that directory.

*Deployment.* A file such as `deployments/nightly.md` has two halves. The frontmatter is the deployment create body, and the Markdown underneath is the message that starts each run. In the frontmatter, point to your other files by relative path rather than by ID, and `ant apply` fills in the IDs:

```markdown
---
agent: ../agents/summarizer.md
environment_id: ../environments/cloud.yaml
# remaining deployment create fields
---

Summarize the pull requests merged since yesterday.
```